**Batch API, `tool_search` deferral and code execution: cheaper but slower**

The Batch API, `tool_search` deferral and code execution round-trips are the Claude API cost techniques that most obviously trade added latency for lower cost. The Batch API defers non-interactive requests to an asynchronous queue. Deferral pairs tool search with `defer_loading` for workloads with many or heavy tool schemas, which adds a search step. Code execution, used with the Files API for tables and PDFs, adds round-trips to a sandbox. These three are the clearest cases among several techniques that carry this tradeoff.